Seven variant names appear twice in one Terraform schema. The names are `organization`, `organization_service`, `rbac_group`, `seat_tier`, `usage_tier`, `user` and `workspace`, and each occurs once under `items.scope` and once under `items.source`. Anyone who has learned the variant list for one of these read-only attributes therefore already knows it for the other. This schema belongs to `anthropic_effective_spend_limits`, a data source of the public beta Anthropic Terraform provider that reports members' effective spend limits.